**Deciding whether to roll it out**

*Our traffic is a mix of workloads and I can't tell if programmatic tool calling would pay off. How do I find out?*

Measure it. Take a representative sample of your Claude API traffic and compare billed input tokens with and without `allowed_callers`, the tool field that enables calls from code. Do this before enabling the feature broadly.

The outcome varies because the feature is a trade. Claude calls your tools from a script in a code execution container (tool version `code_execution_20260120` or later), which adds a small fixed overhead for starting the container and generating the script. In exchange, you can save heavily on tool-result tokens and model round trips. The shape of your workload decides which side is larger.